**Claude Platform traces alongside Claude Code and Cowork traces**

OpenTelemetry traces from the Claude Platform can land in the same observability tool that a team already uses for Claude Code or Cowork. According to Anthropic's October 14, 2026 announcement, teams that already send Claude Code or Cowork traces to such a tool can have the agents they build on the Claude Platform appear there too. Those agent traces come from Claude Managed Agents, the Messages API, and Anthropic SDKs.